**Reference card: models, generations and retention for structured outputs**

Claude's structured outputs feature, which holds responses or tool inputs to a JSON schema, is stable. These model IDs are supported:

| Family | Model IDs |
|---|---|
| Fable | `claude-fable-5-2`, `claude-fable-5-1`, `claude-fable-5` |
| Mythos | `claude-mythos-5-2`, `claude-mythos-5-1`, `claude-mythos-5`, `claude-mythos-preview` |
| Opus | `claude-opus-5-6`, `claude-opus-5-5`, `claude-opus-5`, `claude-opus-4-8`, `claude-opus-4-7`, `claude-opus-4-6`, `claude-opus-4-5-20251101` |
| Sonnet | `claude-sonnet-5-6`, `claude-sonnet-5-5`, `claude-sonnet-5`, `claude-sonnet-4-6` |
| Haiku | `claude-haiku-5-5`, `claude-haiku-4-5-20251001` |

**Generation.** Support is shared across these models, but the causes of problems aren't always the same. Some differ on Claude 5.5 and earlier models; enum values with different capitalization are one example. Note the model before you start debugging.

The remedy for an overly complex schema also has a generational part. On every model, the sequence starts by limiting strict tool use to critical tools. It continues by flattening nested structures where possible, since deeply nested objects with optional fields compound complexity, and ends by considering separate requests or subagents for a large set of strict tools. Claude 5.5 and earlier models add a reduction in optional parameters.

**Zero data retention (ZDR).** Eligibility is qualified, with restrictions on Covered Models. Prompts and Claude's outputs are not stored. The JSON schema alone is cached, for as long as 24 hours after its last use. Tools marked `strict: true` fall under the same terms, because strict tool use runs through the same grammar pipeline.